Dot notation is the way to read a Claude Models API model object in the Anthropic Python SDK. All of its fields are typed attributes, and `capabilities` is no exception. Bracket access, as used on a dictionary, raises `TypeError`.

```python
m = client.models.retrieve("claude-opus-4-8")
m.display_name        # works
m.capabilities        # works: typed object or None
m["capabilities"]     # raises TypeError
```